`max_content_tokens` is a parameter of Claude's web fetch tool, which retrieves webpages and PDF documents. It sets a limit that guards against inadvertently fetching large content that would consume excessive tokens. Choose the value according to the use case and budget. In the Messages API the parameter goes on the `web_fetch` tool definition; in Managed Agents it goes on the agent toolset's `web_fetch` entry.